An engineer configures Claude Code with a pay-as-you-go API key from her company's Commercial organization and asks whether her sessions have zero data retention. The answer turns on the organization's arrangement with Anthropic. Her usage is covered if that organization has Legacy ZDR (legacy zero data retention) for the Claude API, which the contract terms or the Anthropic account representative can confirm. Even with it, turning on metrics logging in Claude Code leaves productivity data, usage statistics for example, outside the arrangement.